The Claude API's Update Session Resource endpoint, part of the Managed Agents beta, has two path parameters, and both are strings. `session_id` selects the agent session, and `resource_id` selects the resource inside that session. They fill the placeholders in the URL, as shell variables do here:

```
https://api.anthropic.com/v1/sessions/$SESSION_ID/resources/$RESOURCE_ID
```